**How do I tell the agent what "done" looks like without outcomes?**

*A teammate says the rubric feature from hosted Managed Agents won't work on our self-hosted Claude Managed Agents server. What do I send in its place?*

Your teammate is correct. Outcomes, where a grader checks the work against a rubric, aren't available on a self-hosted server, and a `user.define_outcome` event gets a `400` error. Put the task description in an ordinary `user.message` event. With the Python SDK:

```python
client.beta.sessions.events.send(
    session_id,
    events=[
        {
            "type": "user.message",
            "content": [
                {"type": "text", "text": "Write a changelog with one line per fix."}
            ],
        },
    ],
)
```

Here `client` is an `Anthropic()` client pointed at your server, and `session_id` is the session's ID, which starts with `sesn_`. The agent reads your description, but no grader scores the result.